# What a Safety Cases poller remembers between runs

When Anthropic sends an organization a Safety Case, the team has 7 calendar days to notice it, investigate, and respond. The Safety Cases API, a beta part of the Compliance API, lets the team's own tools find new Safety Cases by checking regularly. A job that does this has to decide which state survives from one run to the next.

**Keep the newest Safety Case time.** The first run has no starting point, so it leaves `updated_at[gte]` out. After reading the results, the job saves the largest `updated_at` that it saw and sends that value as `updated_at[gte]` on the following run. The reply covers Safety Cases that opened, closed, or got a Safety Notice since then.

**Keep a copy of each Safety Case under its `id`.** Results overlap between runs. The API includes Safety Cases slightly older than the time sent, and it returns a Safety Case again when it closes or gets a Safety Notice. A record that arrives with a known `id` updates the stored copy.

**Keep a second time for Safety Notices.** A Safety Notice is a message from Anthropic about Safety Cases or about the whole organization. Notices come from `GET /v1/compliance/review/notices`. They never change, and they have no `updated_at` or `order_by`, so the job sends `created_at[gte]` with `order=asc` and stores the largest `created_at` read. It reads every page and matches notices by `id`, because results can repeat.

**Discard `next_page`.** This value fetches the next page of one list result and works only within that result. If the filters or the order differ, the API refuses it with a 400 error. Each run therefore starts a fresh list from the stored time.